Priya supplies paint and coatings to independent contractors. Her draft introduction runs four paragraphs, covering her history, her product range and her delivery terms, and she asks Claude how long a first email should really be. The outreach-composer skill in Anthropic's Small Business plugin has a specific length rule: the first message of a sequence stays under 120 words.

The reason concerns the reader. According to the skill, small business owners in this segment sell to people who read on their phone between jobs. The rule appears in Step 3, where Claude writes the sequence, and it is stated for the first message. When Claude drafts Priya's opener under the skill, it keeps the message below 120 words.